**Can I leave `/claude-api latency-optimize` running while I'm away, or will it stall waiting for permission?**

It asks nothing once you tell it to go on without you. With a request like "find what you can, I'm out for two hours, keep it under fifty dollars", the fifty dollars is consent to spend up to that amount on Claude API runs, and the two hours is a limit as well. The budget covers every run inside it and nothing beyond.

If you name no budget, it does only the unbilled work, such as reading code and logs and profiling, and leaves the paid measurement as one step ready for you to approve. Your application's files stay as they were, and changes come back as patch files.